Keeping a Claude API key out of Python code during local development only requires that credentials exist in the environment. Any of three things will serve: a profile from `ant auth login`, a value in `ANTHROPIC_AUTH_TOKEN`, or a value in `ANTHROPIC_API_KEY`. The Anthropic Python SDK picks the credentials up when its client constructor receives no arguments, which is why the bare call `anthropic.Anthropic()` is recommended over a hardcoded key.

```python
import anthropic

# Credentials are resolved from the environment
client = anthropic.Anthropic()
```